Suppose your platform team runs everything on a Kubernetes cluster and asks how Claude Managed Agents sessions can execute their tool calls there instead of in Anthropic's cloud sandboxes. Self-hosting, currently in beta, makes this possible, and workers can be built on any sandboxing platform. For Kubernetes in particular, the recommendation is specific: use the Helm chart that Anthropic describes under "Run sandboxes on Kubernetes". Claude itself still runs on Anthropic's side and receives the tool results.